A student's order-triage script calls Claude once, receives a request to look something up, and stops without a decision. It needs an agent loop. The Claude Cookbook notebook "Cost Optimization on the Claude API" (August 9, 2026) uses this Python pattern inside `for turns in range(1, 7):`, after each API response `r`:

```python
messages.append({"role": "assistant", "content": r.content})
calls = [b for b in r.content if b.type == "tool_use"]
for tu in calls:
    if tu.name in TERMINAL:
        verdict = TERMINAL[tu.name]
if verdict or not calls:
    break
messages.append({"role": "user", "content": [
    {"type": "tool_result", "tool_use_id": tu.id,
     "content": execute_tool(tu.name, tu.input)}
    for tu in calls
]})
```

`TERMINAL` maps decision-making tools to verdicts, and `execute_tool` is the notebook's own function for running a tool. The loop ends on a terminal tool, on a reply with no tool calls, or after 6 turns. Otherwise one user message returns a `tool_result` for each call.